**`zoomus.conf`**

`zoomus.conf` is a configuration file, placed at `~/.config/zoomus.conf`, that fixes missing audio for a Zoom Meeting SDK app running in Docker. The Zoom plugin's Meeting SDK Linux reference says to create it before running the app. It holds a `[General]` heading followed by the setting `system.audio.type=default`, and two shell commands are enough to produce it.

```bash
mkdir -p ~/.config
echo -e "[General]\nsystem.audio.type=default" > ~/.config/zoomus.conf
```